**`read_only_repositories` after a write access removal**

The `read_only_repositories` list of a Claude Tag Bundle can gain an entry when you remove a repository from `repositories`, the write access list. This happens when a person gave that repository both write and read-only access in claude.ai and you removed it from the write access list alone. To end both kinds of access, send both lists to Update Bundle Repositories without the repository. The Claude Tag API is in beta and available to Claude Enterprise organizations only.